**Q: We have a long list of people to sign up for a Zoom meeting. Do we have to add them one request at a time?**

No, the Zoom Meetings API has a bulk call: `POST /meetings/{meetingId}/batch_registrants` performs batch registration under the operation ID `addBatchRegistrants`. The Meetings reference in the Zoom plugin for Claude (anthropics/knowledge-work-plugins) lists it under Invitation & Registration, alongside the other calls for registrants, the people registered for a meeting:

```
POST   /meetings/{meetingId}/batch_registrants            addBatchRegistrants
GET    /meetings/{meetingId}/registrants                  meetingRegistrants
POST   /meetings/{meetingId}/registrants                  meetingRegistrantCreate
GET    /meetings/{meetingId}/registrants/{registrantId}   meetingRegistrantGet
DELETE /meetings/{meetingId}/registrants/{registrantId}   meetingregistrantdelete
```

On the collection path, `GET` lists registrants and `POST` adds one. With a `{registrantId}`, `GET` fetches that registrant and `DELETE` removes them. The delete operation ID, `meetingregistrantdelete`, is entirely lowercase, unlike the others.